**Q: My Telegram bot is paired with Claude Code and working nicely. Can I just leave the access settings at their defaults now?**

The README of the Telegram plugin (`telegram@claude-plugins-official`) recommends one more step. The default access policy is `pairing`, under which the bot answers a direct message with a pairing code. That policy is meant for capturing user IDs. Once you are paired, switch to the `allowlist` policy so that strangers who message your bot don't get pairing-code replies. You can ask Claude to make the change, or run the command directly in your Claude Code session:

```
/telegram:access policy allowlist
```

The README calls this step "Lock it down."